**Parallelization as a deployment step for legal summarization**

Parallelization means sending several API calls to Claude at the same time. It matters for large collections of legal documents because a long document with many tokens might need up to a minute for its summary. Running requests side by side lets the whole collection complete in a reasonable timeframe. The number of simultaneous calls has a ceiling, so a developer should consult Anthropic's rate limits to determine the maximum.